Exceptions, log output and object reprs are three places where a secret must never appear in Anthropic's Python SDK, according to the CLAUDE.md file in the anthropics/anthropic-sdk-python repository. The guide gives contributors a separate mechanism for each kind of sensitive value. A token is kept in a `SecretStr`, while a token-endpoint body is redacted by calling `_redact_body`.